**The `cursor` field of an `EventOccurrence`**

`cursor` is an optional field on `EventOccurrence`, the delivered-event object of the Model Context Protocol (MCP) Events extension (SEP-3415, Final, created 2026-10-05). Typed as string or null, it records the subscription's position after that particular event. Only push and webhook delivery use the per-event field. Poll delivery places the cursor at the level of the `events/poll` response instead. The value is `null` when the event type does not support replay.